`auto_approval` and `decision` are the two kinds of resolution for a spend limit increase request in the Claude API. A resolution is `auto_approval` when the request was approved automatically under the organization's auto-approval setting. It is `decision` for every other resolution, which covers an approve or deny call to the API, an admin's action in claude.ai, or an action by Anthropic.